**Two equivalent ways to approve the Claude app's new permissions**

A Slack workspace admin who needs to approve updated permissions for Claude Tag can stay in Slack and approve the Claude request at **Settings & administration** → **Manage apps** → **App requests**, or use **Add to Slack** on Claude for Slack and accept the consent screen. Both routes grant the same permissions with the app left installed. The test of success is running `@Claude connect`: it should return a pairing code without bringing up the installation again. Either route resolves Slack's **Unapproved permissions requested** message.